A greenhouse monitoring service gives its agent a function that reads a humidity sensor. Sometimes the sensor times out and the function raises; sometimes it returns an empty string. In the failing case the developer's client sends nothing, and the call stays unanswered.

Claude Managed Agents receives the output of a custom tool, one that the client's own code executes, through a `user.custom_tool_result` event. A failure uses the same event: the client sends the failure text with `is_error` set to `True`, and the agent reads that text. For empty output, the Python pattern for sessions with async tools substitutes "(no output)".

```python
try:
    text, is_error = run_custom_tool(call) or "(no output)", False
except Exception as error:
    text, is_error = f"{call.name} failed: {error}", True
client.beta.sessions.events.send(session.id, events=[{
    "type": "user.custom_tool_result",
    "custom_tool_use_id": call.id,
    "content": [{"type": "text", "text": text}],
    "is_error": is_error,
}])
```

`call` is the `agent.custom_tool_use` event, and `run_custom_tool` is his sensor code.